# Incident write-up: a nightly export job that lost reports

*An illustrative postmortem for a Go service built on Claude Managed Agents.*

**Background.** Each night the service runs a session in which an agent writes report files. It then lists the session's files with the Anthropic Go SDK, using these params:

```go
params := anthropic.BetaFileListParams{
    ScopeID: anthropic.String(session.ID),
    Betas:   []anthropic.AnthropicBeta{anthropic.AnthropicBetaManagedAgents2026_04_01},
}
files := client.Beta.Files.ListAutoPaging(ctx, params)
```

This part was correct. `ScopeID` restricts the listing to the one session, and `Betas` supplies the managed-agents beta. The three defects lay elsewhere.

**Defect 1: listing too early.** The job listed files once, the moment the session went idle, and treated an absent report as a failure of the agent. Output files can take a few seconds to show up in the list after a session goes idle. The job now repeats the listing when an expected file is missing.

**Defect 2: aborting on a 400.** The job tried to download every entry and stopped at the first error. Some listed files have `Downloadable` set to false, and downloading one of those fails with a 400. A guard at the top of the loop resolved it:

```go
if !f.Downloadable {
    continue
}
```

**Defect 3: paths built from `Filename`.** Local paths came from a value that the service did not control, since the agent or the uploader chooses each filename. Files are now stored under their file ID in a per-session directory, and the filename is only logged:

```go
outDir := filepath.Join("session_files", session.ID)
if err := os.MkdirAll(outDir, 0o755); err != nil {
    panic(err)
}
path := filepath.Join(outDir, f.ID)
fmt.Printf("%s %q\n", path, f.Filename)
```